An equal count can hide a different selection. Both Bedrock platforms show two Claude Mythos models for Messages API classifier refusals (requests declined by safety checks), so counting entries does not tell a developer whether a given version is included. The pair with versions 5.2 and 5.1, Claude Mythos 5.2 and Claude Mythos 5.1, belongs to Amazon Bedrock (bedrock-runtime). The pair with versions 5.1 and 5, Claude Mythos 5.1 and Claude Mythos 5, belongs to Amazon Bedrock.